# Anatomy of a Get Artifact Activity response

The Claude API endpoint `GET /v1/organizations/analytics/artifacts`, called Get Artifact Activity, summarizes the artifacts that an organization created on one UTC day. A successful call returns status 200 and a JSON object with two members, `data` and `next_page`. This sample uses placeholder values to show every field:

```json
{
  "data": [
    {
      "artifact_type": "artifact_type",
      "artifacts_created_count": 0,
      "distinct_user_count": 0,
      "is_shared": true,
      "published_artifacts_created_count": 0,
      "product": "product",
      "rbac_group_id": "rbac_group_id",
      "rbac_group_name": "rbac_group_name",
      "user_id": "user_id"
    }
  ],
  "next_page": "next_page"
}
```

Each element of `data` describes a bucket, meaning the artifacts that share one combination of keys. Two keys appear on every row. The string `artifact_type` is a canonical MIME type such as `text/markdown`, or `other`, and the boolean `is_shared` says whether the artifacts have ever been shared. Three numbers measure the bucket: `artifacts_created_count` counts the artifacts created that day, `distinct_user_count` counts the different users who created them, and `published_artifacts_created_count` counts how many of them have been published, which never exceeds the number created.

The other four fields are optional. `product`, `rbac_group_id` and `user_id` each appear only when the request named that dimension in `group_by[]`. The display name `rbac_group_name` accompanies `rbac_group_id` when name resolution is available. It is null if the group was deleted or its name could not be resolved, so `rbac_group_id` is the stable key.

Although the sample shows a string in `next_page`, a cursor exists only for grouped queries. An ungrouped query returns all of its rows at once, and its `next_page` is always null.